Egress rules for an MCP tunnel on Claude Platform, a research preview feature, involve one port and two address ranges. The port is 7844, for both TCP and UDP. The ranges are `2606:4700:a0::/44` for IPv6 and `198.41.192.0/19` for IPv4, which belong to the Cloudflare servers known as the tunnel edge. On the inbound side, no port gets opened. The process inside your network that generates this traffic is cloudflared, the open-source tunnel connector from Cloudflare, which is unrelated to a Managed Agent.